**The Compliance API path is `/v1/compliance/apps/code/artifacts`, with "code" in it. So these Artifacts all come from Claude Code, right?**

No, the definition is wider than the path suggests. In Anthropic's Compliance API, an Artifact can be a page or site from a Claude product, and Claude Code is only one example alongside chat and Cowork. It can also be a document made from one of Anthropic's built-in Artifact types, which include Claude Docs, Slides and Design. To tell which kind you are looking at, read the `artifact_type` field of the `ArtifactListResponse` object. A Claude Doc, for instance, has the `artifact_type` value `claude_docs`.